**Troubleshooting: the Rate limits page shows "Contact sales" on Claude Platform on AWS**

*Symptom:* You signed in to the Claude Console as Admin for a Claude Platform on AWS organization. The **Rate limits** page offers **Contact sales** where **Request higher limits** should be, or the form fails when you send it.

*Cause 1: a missing IAM action.* The feature goes through the AWS gateway, where IAM governs access. Without `aws-external-anthropic:ListAccountRateLimitIncreaseRequests`, the button is silently replaced by **Contact sales**. Without `aws-external-anthropic:CreateAccountRateLimitIncreaseRequest`, the form opens but errors on send.

*Cause 2: the action is granted on the wrong resource.* Both actions are account-scoped, and each must be allowed by a statement with `"Resource": "*"`. A statement limited to workspace ARNs fails to grant them even when it uses `List*` or `Create*`. The `AnthropicFullAccess` managed policy includes both. For any other policy, the other AWS managed policies included, read the policy document.

*Cause 3: the organization can't use the form.* This applies when HIPAA readiness is enabled, a Zero Data Retention (ZDR) arrangement is in place, or customer-managed encryption keys (CMEK) are turned on. The symptoms are the same, and adding both IAM actions changes nothing. Send the details the form would have collected to your Anthropic account representative or to Anthropic support at https://support.claude.com.

*If you are in the wrong organization:* the Claude Console offers no organization switching for Claude Platform on AWS. Sign out, then sign in again from the AWS Console with the IAM role for the AWS account that owns the organization you want.